**Log checkpoints for a no-gap MCP tunnel change on Docker Compose**

Three log checks stand between starting a second Compose project and retiring the first. They belong to the no-gap method for a Claude Enterprise MCP tunnel on a single host, in which both projects run from the same deployment directory and all commands share one shell.

| Checkpoint | Log | Continue only if |
|---|---|---|
| Proxy started | `mcp-proxy` | `mcp-proxy listening` appears |
| Tunnel client started | `tunnel-client` | `relay authenticated` appears and no line says `at capacity` |
| Tool calls | `mcp-proxy` | `request completed` has status `200` or `202`, and no call failed |

The first checkpoint comes from the commands that save the project names in `OLD` and `NEW` and start only the proxy:

```bash
OLD=$(docker compose config | sed -n 's/^name: //p'); NEW=mcp-tunnel-$(date +%s)
docker compose -p "$NEW" up -d mcp-proxy && sleep 5 && docker compose -p "$NEW" logs mcp-proxy
```

The second follows the start of the tunnel client:

```bash
docker compose -p "${NEW:?}" up -d && sleep 5 && docker compose -p "$NEW" logs tunnel-client
```

For the third, keep making tool calls from Claude and read the new proxy's log until the completed request shows up:

```bash
docker compose -p "${NEW:?}" logs mcp-proxy
```

A miss at any of the three has the same remedy. Remove the new project before another attempt:

```bash
docker compose -p "${NEW:?}" down
```

Revert or fix the edit right away as well. The first project reads those same files whenever it restarts.